"That feature is off by default, so can we drop it from the list?" asks a product owner reviewing the audit of her team's database proxy.

Under the Early Reachability Audit in Anthropic's Claude Security plugin, the answer is no. One rule is fixed for the whole audit: a configuration-gated branch is takeable. Claude records, per path, the options that must be set to reach it, and a default is never grounds to prune. The stated reason is that the operator, not the attacker, chooses the configuration, and deployments in the field run all of them.

There is one limit. The recorded option set must be simultaneously acceptable to the program. If reaching a path takes two options that the proxy rejects in combination, that path is unproven, not inventory. The off-by-default feature stays on the list, with its enabling options noted as metadata.